At a property-management firm, a developer pointed every OAuth URL for a maintenance-ticket MCP server at an address under `tunnel.anthropic.com`. Now the login page won't load in employees' browsers.

An OAuth sign-in through an MCP tunnel in Claude Enterprise has two callers with different reach:

* **The member's browser** calls the authorization endpoint. That endpoint must be public, or on a corporate network that the member's device is on.
* **Claude** calls the metadata, the token endpoint, and any dynamic client registration endpoint. Each of these must be public or on a tunnel hostname.

A tunnel hostname, such as `https://auth.abc123.tunnel.anthropic.com`, accepts connections only from Claude, so a browser can't load it. The developer should move the authorization endpoint back to a public or corporate-network address, and keep tunnel hostnames for the endpoints that Claude calls.